Choosing one model that shows progress updates, Claude's notes between tool calls, on every supported platform narrows the field to two: Claude Opus 5.5 and Claude Sonnet 5.5. Each other model is absent from at least one platform's beta list. The tightest list adds just Claude Sonnet 5.6 to that pair, for three models in all, and it belongs to Microsoft Foundry (hosted on Azure).